Once a Claude Messages API conversation is compacted, earlier thinking blocks do not carry past the summary. Whatever the model retains of the prior work is what the summary in the `compaction` block records. Developers who write their own summarization prompt for beta threshold compaction (header `compact-2026-01-12`) should therefore name what to preserve, such as code snippets, variable names and technical decisions. That prompt goes in the `instructions` parameter of the `compact_20260112` edit.